Supply/demand balances, compliance risk, freight markets, refinery operations, port calls, AIS vessel tracking and trade flows described as analyst-verified are the subjects that one Claude marketplace listing says Claude can read about through a single connector. That listing belongs to the Kpler MCP connector, which draws the material from Kpler's maritime and commodities intelligence on a read-only basis.